**Where a Foundry key lives on Compose and on Kubernetes**

A Foundry API key reaches a self-hosted Claude Managed Agents server as an environment variable, and the install type determines how. The Compose stack needs the variable passed to the server. Kubernetes needs it stored in the `cma-server-upstream` Secret, which goes by another name in installs whose server values file sets `earlierNames: true`. For calls to Microsoft Foundry, the variable in both cases is `ANTHROPIC_FOUNDRY_API_KEY`.